# Enterprise authorization in MCP: what SEP-990 proposed

The Model Context Protocol (MCP) has a proposal aimed at companies that already manage how their employees sign in. It is SEP-990, titled "Enable enterprise IdP policy controls during MCP OAuth flows". Aaron Parecki (@aaronpk) wrote it, and it was created on 2025-06-04. It is a Standards Track proposal, was submitted as PR #646, lists no sponsor, and has reached Final status.

The abbreviation IdP in the title stands for identity provider, the system where an organization's users log in. SEP-990 describes an extension that authorizes MCP clients in corporate environments securely and interoperably, and it does so by building on the enterprise identity infrastructure that the organization already has.

The proposal names two groups who benefit.

**End users.** Consider an employee whose MCP client works with several services inside the company. The SEP-990 extension removes the need for that employee to connect and authorize the client manually for each individual service.

**Enterprise admins.** The people who administer the organization gain visibility into which MCP servers can be used there, and they gain control over that set.

The two benefits answer different questions. An employee who asks "why must I authorize my MCP client again for every internal service?" is describing the first problem. An admin who asks "how do I see and decide which MCP servers our people are able to use?" is describing the second. SEP-990 addresses both with one extension to MCP authorization.